A controller at a growing software company runs each month-end from memory and a messy spreadsheet. She never knows what order the work should go in or what is holding it up. The close-management skill in Anthropic's finance plugin addresses this. It lives at `finance/skills/close-management/SKILL.md` in the GitHub repository anthropics/knowledge-work-plugins, and its frontmatter reads:

```
name: close-management
description: Manage the month-end close process with task sequencing, dependencies, and status tracking. Use when planning the close calendar, tracking close progress, identifying blockers, or sequencing close activities by day.
user-invocable: false
```

The skill fits her problem because it covers ordering, dependencies and status together. She gets it with the finance plugin, which is designed primarily for Cowork and also works in Claude Code:

```bash
claude plugin marketplace add anthropics/knowledge-work-plugins
claude plugin install finance@knowledge-work-plugins
```